# Turning on Enterprise Frontier Safeguards for requests sent through a vendor

Enterprise Frontier Safeguards (EFS) is an Anthropic program in beta. When a company uses Claude inside a software vendor's product and is approved through that vendor's link, its requests through the product get EFS if the vendor supports it. Activation is divided between the company and the vendor.

The company's part takes place in the Verification Portal at https://portal.anthropic.com, Anthropic's site for applying to programs. It begins with reading what getting access changes. The admin then opens **Enterprise Frontier Safeguards** under **Programs** and clicks whichever setup button appears, for example **Finish setup**. The portal asks how each organization is used, and the admin answers with the setup guide's definitions of internal use and customer use. Confirming the program requirements and accepting the terms come next.

Several of these choices can't be reversed by the company on its own. Linking another of the company's organizations, selecting **Customer use**, and accepting the terms are examples.

The vendor's part concerns the bucket and key, which the company holds. The company asks the vendor how to set them up. Connecting them and enabling EFS in the product is then the vendor's job. The Claude Console plays no role in adding these resources: the company shouldn't add cloud resources there for requests that travel through the vendor.

Approval gained this way isn't confined to the vendor's product. Requests that the company sends directly to Anthropic fall under the same approval. Their setup is a separate procedure, the Finish setup step in the main process for applying to EFS.